**My developers have their own `apiKeyHelper` setups. I assume those keep working if I let Claude Code use browser sign-in to our gateway in place of the Entra broker?**

They don't. On a gateway or Amazon Bedrock proxy connection whose sign-in flow is `broker` (the operating system's Microsoft sign-in component), turning on **Allow Claude Code to sign in with the browser instead of the Entra broker** overrides local configuration. The next time a signed-in developer starts Claude Code, your gateway or proxy replaces their own provider settings and their `apiKeyHelper`. From then on, Claude Code refuses every prompt until the developer does two things: approves the gateway's address and signs in by running `/login`.